Message threads are a beta feature of the Claude Messages API. With a thread, the API can keep the conversation, so each later request sends only the new messages instead of the full history. Threads are best-effort and short-lived, which means the application still keeps the whole conversation on its own side.